`IDS.env` is the file where the launch-your-agent skill has Claude record every id that the Claude Managed Agents API returns, as soon as it arrives. The file is loaded with `set -a` so that child processes, such as Python parsers and scripts, can see the variables:

```bash
echo "AGENT_ID=..." >> IDS.env
set -a; source IDS.env; set +a
```

Each launch step reads `IDS.env` first and skips any object that already exists, so a step that failed can be run again without creating duplicates.